A QA tester at a webinar company has been handed a sample Zoom bot for Linux. She needs to tell it which meeting to enter, give it the password and token, and have it receive media without sending any.

The demo in the Linux Meeting SDK guide of the Zoom plugin for Claude reads these settings from a file named `config.txt`:

```
meeting_number: "1234567890"
token: "YOUR_JWT_TOKEN"
meeting_password: "password123"
recording_token: ""
GetVideoRawData: "true"
GetAudioRawData: "true"
SendVideoRawData: "false"
SendAudioRawData: "false"
```

She puts her own meeting's number in `meeting_number`, her JWT in `token`, and the password in `meeting_password`; the sample leaves `recording_token` empty. The last four keys are flags written as "true" or "false". The sample values set `GetVideoRawData` and `GetAudioRawData` to "true" and `SendVideoRawData` and `SendAudioRawData` to "false", which is the receive-only combination she wants.